An HR business partner cannot finish her benefits benchmarking for a new country until someone else answers a question. She wants the project record to show that the task is stuck, and she wants to pick out the HR tasks from the rest.

The expansion tracker has fixed values for both needs. This YAML file comes from the international-expansion skill in the employment-legal plugin of Anthropic's claude-for-legal repository, and each open item in it carries these two fields:

```yaml
category: [structure / tax / finance / hr / outside-counsel / compliance]
status: [open / in-progress / done / blocked]
```

An item's `category` is one of six values: structure, tax, finance, hr, outside-counsel or compliance. Its `status` is one of four: open, in-progress, done or blocked. Her benchmarking task would have the category hr, and blocked is the status that matches work that cannot move.